**Telling apart HTTP 400 responses when listing files on the Claude API**

An HTTP 400 from `GET /v1/files` can have several causes, and the status number alone does not separate them. The response body does, through the field `error.details.error_code`. For the Claude API's List Files endpoint, the codes that come with status 400 are `organization_on_hold`, `cmek_key_network_blocked`, `cmek_key_disabled` and `claude_code_key_creator_not_member`. Error handling also has to allow for the general HTTP errors, which every method of the API can return in addition to its own codes.